**Running the MCP Inspector in a container**

A developer who wants to examine Model Context Protocol (MCP) servers from Docker, on either `linux/amd64` or `linux/arm64`, can pull a ready-made MCP Inspector build from GitHub Container Registry. Port `6274` should be published on loopback only, which means writing the mapping as `127.0.0.1:6274:6274` and never dropping the address part. The image to name in the command is `ghcr.io/modelcontextprotocol/inspector`:

```bash
docker run --rm -p 127.0.0.1:6274:6274 ghcr.io/modelcontextprotocol/inspector
```